A refresh that reaches the Claude API after the cached prefix has expired restores nothing at the cheap rate. It is treated like an ordinary next turn would be, and the whole prefix is written again. The charge is 1.25 times the input price on the 5-minute duration or 2 times on the 1-hour duration, in place of the lower read price. That charge is the prompt cache write price, and a late keep-alive request pays it, so keep-alives help only while the entry is still live.